A bike-share operator's archive of browser side panel conversations runs a deduplication step: when a chat and a cloud session overlap in wording, it keeps the longer one. The developer also wants a flag to select only the browser-originated ones.

Both ideas lose data. Claude in Chrome, the browser extension, can run a conversation as a Cowork session in the cloud or as a chat in the unified Claude experience. In the Compliance API (Claude Enterprise only), neither record has a field saying it came from Claude in Chrome. The export has to take every session with `product_surface` `cowork_remote` from the remote session endpoints and every chat from the chat endpoints. Overlap is expected, because a chat can continue in a remote session, and either one can contain content missing from the other. Keep both records.